**Q: Our workspace has custom git diff drivers and textconv configured. Am I right that Claude Code's `/diff` view ignores them?**

Yes, that has been the case since Claude Code 2.1.222. The release switched three kinds of diff to raw git blob content, ignoring any diff drivers and textconv configured in the workspace. The three are the `/diff` view, the Remote Control workspace diff, and the file-edit diffs in Claude Code on the web sessions. What these views compare is the raw blob content, not the output of the workspace's configured driver or text conversion.